**My Go tool runner uses stop sequences, a forced tool choice and an output format. Do I have to strip those out myself before compacting and then restore them?**

The runner does that for you. The API doesn't accept certain params alongside `Compaction`, so the Anthropic Go SDK's tool runner omits them from the compaction request that `CompactBeforeNextTurn()` schedules (under the `compact-2026-09-04` beta) and sends them again afterwards. The omitted params are:

- `ContextManagement`
- `StopSequences`
- a `ToolChoice` that forces tool use, which means `any` or `tool`
- the output format: `OutputConfig.Format` or `OutputFormat`, plus the `OutputConfig.Format` of every entry in `Fallbacks`

One combination isn't smoothed over. While `ContextManagement` contains a `compact_20260112` compaction edit, the compaction isn't sent at all, and the next `NextMessage()` or `NextStreaming()` call returns an error.